**Dropped connections with no breaker trip**

A food delivery company renewed the certificate on its AI security server, and checks began failing. The server receives employee prompts through Inference hooks in Claude Enterprise and returns allow or deny verdicts. The settings page lists `DlpWebhookTransportError` repeatedly, yet the circuit breaker, which stops enforcement after sustained server failures, hasn't tripped.

That combination is normal, because transport errors don't count toward the breaker. The error means the connection failed or dropped before a complete answer arrived. Example causes:

* The hostname didn't resolve, or resolved to a private address.
* The connection was refused or reset.
* The TLS handshake failed.

Given the certificate change, the handshake is the engineer's first suspect. If TLS, DNS and the listener all check out, the fault may lie elsewhere: a network problem on Anthropic's side can produce this same error, still under the `webhook_error` category.